Two regional actuals exports in different shapes, NA and EMEA, become one consolidated summary with three variances flagged in an Anthropic demo of Claude running on "Opus High." Another demo compares a company against five peers in an Excel comps table that sits behind a PowerPoint slide, using guidance and KPIs taken from an earnings transcript and a 10-Q. A budget example re-phases H2 in Excel, with each changed cell flagged. All three are finance sample tasks on the Claude product overview page.